**I'm a paralegal and someone told me I can get at our case files from Claude. What is LawY?**

LawY is a plugin listed in the Claude marketplace on claude.com. Its listing describes it as a way to "Efficiently work with your legal matters and documents from within Claude." With it added to Claude, you can work with the matters you have in LawY, and the documents inside those matters, directly from Claude. The work is done through the LawY MCP server, which gives Claude a set of tools for those matters and documents. The marketplace page has an "Add to Claude" button for adding the plugin.